Where a Claude user lives determines where to look for a crisis helpline. Outside the United States, they can search a global directory of services that ThroughLine maintains, located at claude.findahelpline.com. Inside the United States, they can either text or phone the 988 Suicide & Crisis Lifeline to reach someone trained to help in difficult moments.